Windows users who want a hook to validate a Claude Code subagent's commands, as the `db-reader` example does with its `PreToolUse` check for SQL write keywords, make two changes from the macOS and Linux setup. First, the validation script is written in PowerShell. Second, the hook entry in the subagent's frontmatter gains one more setting, `shell: powershell`.